Practicing conversation in any language, with feedback arriving in real time, is one use proposed for a voice assistant that pairs ElevenLabs with Claude. Claude's suggested role is to adjust difficulty to the learner's skill, offer better phrasing and correct pronunciation, and the idea is named Language Learning Tutor. Getting action items, key takeaways and summaries from a meeting that was recorded and transcribed live is another, called Meeting Note-Taker. Both are suggestions from the ElevenLabs <> Claude cookbook in Anthropic's claude-cookbooks repository.